Once a month, a contractor who maintains kiosk software for several car washes opens nine package pages, one after another, to see whether any Anthropic tool has moved ahead of her installs.

A single URL replaces that routine, because Anthropic publishes the latest versions as JSON:

```
https://platform.claude.com/docs/sdk-versions.json
```

The latest versions are `2.24.0` for the `ant` CLI, `2.25.0` for the Python SDK, `1.25.0` for TypeScript, `13.25.0` for C#, `2.27.0` for Go, `3.27.0` for Java, `1.25.0` for PHP, `2.25.0` for Ruby and `0.5.0` for the beta Rust SDK. Numbering is separate per tool, so C# at `13.25.0` and PHP at `1.25.0` are both current. She fetches the JSON file and compares it with what each project has installed. A gap in the major version matters most, since each major version of a client SDK sends one API version by default.